**There seem to be two things called `metadata`. Which one takes the individual user's ID when the Claude user profile covers a whole company?**

Use the one on the Messages request. A company's user profile stands for the company, so it doesn't say which person sent a given request. When a request comes from one person you can identify, set `metadata.user_id` in the request's own `metadata` object to an identifier for them.

The user profile also has a `metadata` field, but that is a separate thing and isn't where this value goes. Keep sending the company's `uprof_` ID in the `anthropic-user-profile-id` header too. The per-person identifier is an optional addition to it.